# Memo to a support lead: material needed for our Claude chatbot prompt

**From:** the developer building the bot
**Stack:** Claude API, Python, Claude Opus 5.6, modeled on Anthropic's Acme Insurance support example

Our task prompt will be written in three layers and merged into one string as the last step. I need content from your team for each layer, in this order.

**First, static context.** Please send the company and product information that doesn't change from chat to chat. Acme's version has a company overview with business hours, plus one block per insurance product described.

**Second, sample conversations.** Anthropic recommends at least 4–5 "good" interactions, so treat that range as the minimum. Choose exchanges that represent the ideal conversation with one of our customers. A sample may show a guardrail being applied or a tool call, meaning a point where the assistant has the application run a function such as a quote calculator.

**Third, dos and don'ts.** Samples come with explicit instructions about how to treat customers, and these can be drawn from brand guardrails or support policies. Acme stores them in one constant. Here are its opening line and last three rules:

```python
ADDITIONAL_GUARDRAILS = """Please adhere to the following guardrails:
...
3. Do not speculate about future product offerings or company plans.
4. Don't make promises or enter into agreements it's not authorized to make.
You only provide information and guidance.
5. Do not mention any competitor's products or services.
"""
```

Those three rules prohibit guessing at the roadmap, committing the company to anything unauthorized and naming what rivals sell. They define the bot as a provider of information and guidance only. Please mark which of the three match our policies and add any rules of our own.